**Why the Claude API looks behind each returned thinking block**

Reasoning only makes sense against the material it was about. A thinking block from Claude Mythos 5.2 reasons over the `system` prompt, the `tools`, and every message ahead of it, and together these are called the block's prefix. So each time a request hands thinking blocks back to a model with preserved thinking, as Claude Mythos 5.2 is, the Claude API compares that content. The comparison is called the prefix check.